Dmitri, an IT administrator at a Claude Enterprise organization, runs through an old list of role IDs to look each one up. Most calls succeed, but one comes back with HTTP 404, and he wants his script to recognise that case and note the ID.

He is using the Get RBAC Role endpoint of the Claude API, `GET /v1/organizations/rbac_roles/{rbac_role_id}`, which is restricted to Claude Enterprise organizations. The endpoint lists a single specific error code for status 404, and it is `rbac_role_not_found`. The code appears in the response body as the value of `error.details.error_code`.

Dmitri has his script read that field whenever a call fails and record the ID when the value equals `rbac_role_not_found`. Other failures go down a separate path, since the endpoint also has two 400 codes and can return the Claude API's general HTTP errors.